Two different workspace changes have been refused in one afternoon at a company that sells a speech-coaching app. An engineer tried to enable Anthropic's safeguards program for a new customer workspace, then tried to switch off review by Anthropic's staff. Both attempts failed, and he suspects two separate problems.

One cause can account for both. On Claude Platform, Anthropic refuses to turn on Enterprise Frontier Safeguards (EFS) or to turn off Anthropic Human Review for a workspace while the Compliance API is off.

The fix is a matter of order: turn on the Compliance API first, then make the workspace change. The engineer should also confirm that he isn't working in the Default Workspace, because Anthropic refuses the same two changes there, and another workspace has to be used.